Context-centric decomposition divides work by what context each agent needs rather than by what type of work it does. Anthropic argued for it in an earlier post and says in "Multi-agent coordination patterns" (April 10, 2026) that the principle also applies when choosing a coordination pattern. The five patterns covered there (generator-verifier, orchestrator-subagent, agent teams, message bus and shared state) differ in how they manage context boundaries and information flow.